**I assumed an LLM judge would fail any answer that adds unverified claims. What actually got failed in the Claude Cookbook RAG run?**

Extra material alone was not enough to fail. In the recorded end-to-end evaluation of the Claude Cookbook guide "Retrieval augmented generation" (July 2, 2024), the Claude 3.5 Sonnet judge accepted a Claude 3 Haiku answer that listed an unverified third resource, the developer community, because it captured the two expected resources and contradicted nothing in the reference Correct Answer.

Failures came from missing or replacing a key point. On a question with two expected methods, one answer got the first method right but substituted a different second method. The judge called this a critical error and set `is_correct` to `false`.